**Shape of a URL-based MCP server in Managed Agents responses?**

It is an object with three fields. The beta Claude Managed Agents API returns a URL-based MCP server connection as `BetaManagedAgentsMCPServerURLDefinition`. The `type` field is the literal `"url"`, while `name` and `url` are both strings. An illustrative value, with a made-up name and address, looks like this:

```json
{
  "type": "url",
  "name": "example-server",
  "url": "https://example.com/mcp"
}
```

This type describes the connection as it appears in API responses, and none of the three fields is marked optional.